# Code review: removing a ZDR eligibility mark with the Claude API Python SDK

The change under review offboards an end customer (a customer of the company that builds on Claude Platform) from zero data retention (ZDR). It clears the eligibility mark, the entry in `policy_attestations` on the user profile that tells Anthropic the company established eligibility.

```python
client = anthropic.Anthropic()

profile = client.beta.user_profiles.update(
    "uprof_011CZkZCu8hGbp5mYRQgUmz9",
    policy_attestations={"efs_edc_20261119": None},
    betas=["platform-efs-attestation-2026-11-05"],
)

print(profile.policy_attestations)
```

**The call is correct.** It uses the beta method with `platform-efs-attestation-2026-11-05`, the same beta that set the mark, and `None` sends `null` for `efs_edc_20261119`. After it succeeds, the printed `policy_attestations` no longer includes that key.

**The order is wrong.** The pull request description says that this call turns ZDR off, and it leaves the routing change for later. Clearing the mark doesn't stop requests from going out with ZDR. Ship the routing change first, so that this end customer's requests are no longer sent with ZDR, and run the update afterward.

**A condition is missing.** Ending ZDR means that you stop sending the requests with ZDR, and removing the mark isn't always part of it. Run this update only when the end customer doesn't also have Enterprise Frontier Safeguards through us. If they do, the mark stays.

**The suggested alternative should be dropped.** One comment proposes creating a fresh, unmarked user profile in place of this update. An end customer's user profile shouldn't change. Where a replacement is really needed, the limit is one change in any 30-day period, and for an end customer who is still served with ZDR, the new profile has to be marked before its ID is sent on requests.